**I want every message batch from the Claude API in C#, and I really don't feel like tracking pages myself. Is there a shortcut?**

Yes: call `Paginate()` on the page that a list method returns. In the Anthropic C# SDK, `Paginate()` gives you an `IAsyncEnumerable` over all results across all pages, and it fetches more pages automatically as they are needed.

```csharp
using System;

var page = await client.Messages.Batches.List(parameters);
await foreach (var item in page.Paginate())
{
    Console.WriteLine(item);
}
```

`client` is an `AnthropicClient`, and `parameters` holds the parameters for the list request. The loop body sees one item at a time, so page boundaries never appear in your code.